**Which Claude Code mod began running in `-p`, the SDK, Desktop and IDEs**

Four more environments started running one of Claude Code's built-in mods in release 2.1.333: `-p` runs, the SDK, Desktop and IDE extensions. Conversations exported from VS Code were affected too, because switching this mod off began to take effect for those exports in the same release. The mod in question is the built-in verbs mod.